Kenji's mobile team keeps pasting code into Slack by hand because Claude doesn't use the repository set up for their channel. The channel is open to two workspaces of the same Claude organization, and Claude once posted that it uses the organization's default settings there.

Claude Tag offers two ways to stop the pasting. The team can work in a channel that belongs to a single workspace, where requests use that channel's own configuration, including its repositories, connectors, and instructions, and the multi-workspace notice doesn't appear. Alternatively, what the shared channel needs can be added on the **Slack** page at `claude.ai/admin-settings/claude-tag`. That page supplies the access and settings Claude uses in multi-workspace channels, and they apply in every workspace.